**What does a well-built prompt for consistent Claude output contain? I'd like a skeleton to imitate.**

Anthropic's example prompts combine three parts in the user turn: a role, a task and a format specification. The sales-report prompt opens like this (template shortened to its first metric):

```text
You're an insightful Sales Intelligence AI. Generate today's sales report.

Structure the report like this:

<report>
    <summary>
        <metric name="total_revenue">$0.00</metric>
    </summary>
</report>
```

The first sentence is the role, the second is the task, and "Structure the report like this:" introduces the XML template. Anthropic's customer-feedback prompt has the same three parts: "You're a Customer Insights AI.", a request to analyze the feedback, and a list of JSON keys. For JSON that follows a schema, use structured outputs unless you need more flexibility.